**Auditing authentication and access control with Claude**

A user who wants to hunt for IDOR (insecure direct object reference) flaws, review access control, find identity breaches or audit auth has a dedicated skill in the Claude marketplace's Descope plugin. The review it carries out is static, and it looks for vulnerabilities in both authentication and authorization. Typing `/auth-review` is another way to call on it, and the skill itself is named `auth-review`.